Stability decides whether a piece of a Claude request is worth caching. A system prompt or a set of tool definitions that stays the same over many calls is an ideal fit, and a message history sent again unchanged can be reused too. Content that differs frequently gains nothing, because a cached entry only matches identical text. This is the selection rule for prompt caching in the Claude Academy course "Claude with Google Cloud's Vertex AI": the feature is most valuable for content that is sent repeatedly.